**Which headers a gateway should let through**

At a publishing house, all outbound API traffic passes through a gateway that drops any header missing from an allowlist. Ravi, the platform engineer, is adding a route so that an internal app can list the organization's user profiles from the Claude API, and he needs to know which Anthropic-specific headers to allow.

The beta List User Profiles endpoint, `GET /v1/user_profiles`, accepts three optional headers: `anthropic-version`, a string; `anthropic-beta`, an array of beta values; and `anthropic-workspace-id`, a string. Ravi adds all three so that callers can send any of them.

A plain request sets the version and authenticates with a bearer token, so `Authorization` goes on his list as well:

```bash
curl https://api.anthropic.com/v1/user_profiles \
    -H 'anthropic-version: 2026-10-21' \
    -H "Authorization: Bearer $ANTHROPIC_API_KEY"
```

The equivalent request on Claude Platform on AWS also includes `anthropic-workspace-id`.